Viktor secures Windows desktops at a shipping firm and wonders: if the company's Claude Code policy file becomes unreadable, will a policy that a developer wrote in their own registry area be selected instead?

It won't. Claude Code doesn't select the user-writable HKCU registry, its lowest-ranked managed settings source, while an admin document is present above it. An admin document comes from remote settings, MDM or OS-level policy, or managed settings files. It counts as present in any of these cases:

- It sets any policy key (any key except `wslInheritsWindowsSettings` and `managedSourcesBehavior`) to a value other than `null`, even one Claude Code can't read.
- It is a managed settings file or `managed-settings.d` directory that exists but can't be read.
- It is an HKLM value too large to read.
- Outside WSL, it is an HKLM value that Windows denies access to.